**Per-span content limit on a telemetry destination**

Before the API delivers a span to a telemetry destination, it shortens any content that exceeds the destination's byte limit down to that size. The limit is counted for a single exported span. A destination can also be subject only to the API's maximum, and then the value reads as `null`. In the Anthropic Terraform provider, the `anthropic_telemetry_destinations` data source reports this number, read-only, as `items.traces.max_content_bytes`.

```
items.traces.max_content_bytes (Number)
```